# Upgrade checklist: Claude Code releases that protected background work

Teams that rely on Claude Code background sessions, which keep running without a terminal and are managed in agent view (`claude agents`, research preview), can use this list to pick a minimum version. Each item names something that could be lost or disrupted and the release that changed it.

- [ ] **Running subagents, v2.1.203.** Pressing `←` to background a conversation while subagents were running used to restart them after ten seconds. This release waited for them.
- [ ] **Conversation history in a worktree, v2.1.207.** A session that had moved into a git worktree began keeping its conversation when agent view restarted its process.
- [ ] **Undelivered replies, v2.1.208.** When the background service was unreachable or a send failed, the reply was saved and became the session's next prompt once its process started again. Previously, a reply lost during an unreachable period was discarded.
- [ ] **Unpushed commits, v2.1.208.** Deleting a session kept both the worktree and the row if the worktree held commits not pushed anywhere or if another session claimed it, so commits weren't destroyed and worktrees weren't orphaned. A branch change alone no longer prevented cleanup: the worktree was removed even after the session had switched it to another branch.
- [ ] **Claude's task list, v2.1.210.** Backgrounding with `←` brought the list along to the background session, where it had been dropped before. The row you came from also kept a bold, undimmed name after the selection moved.

Version 2.1.210 is the earliest release that follows all five changes.